**Decision guide: choosing a feed for each regulator in the regulatory-legal plugin**

During Part 4 (2-3 minutes) of `/regulatory-legal:cold-start-interview`, a skill in the regulatory-legal plugin of Anthropic's claude-for-legal repository, Claude maps a source to each regulator on the user's watchlist, the list of regulators the plugin monitors. The instructions branch as follows.

**The regulator is a US federal agency.** The default is the Federal Register API (federalregister.gov/api). The skill calls it the stable primary source for these agencies and says it returns structured data by agency, document type, effective date and comment deadlines.

**The regulator is anything else.** State AGs, California's CPPA, EU DPAs, sector-specific regulators and non-US regulators fall here. Claude asks the user for a preferred feed URL or sends them to the agency's website for the current one. The skill's reason: "Feed URLs change; don't rely on a cached list."

**The regulator has no known free feed.** Claude flags it, asks how the user tracks that regulator today, and records the manual-entry fallback. Manual entry lets the user paste in an item seen in a newsletter or a legal news service, or received from outside counsel, to have it diffed against their policies with any gaps tracked. It works without a subscription, and the config notes that it is enabled.

**The team pays for a regulatory feed or uses CourtListener.** Claude asks which provider and alerts, or which trackers, and configures them as an enrichment layer over the free feeds.

**The team has no subscriptions.** Setup proceeds anyway. Free feeds are the baseline that gives every team monitoring, and paid feeds are "additive, not required."